**Q: I don't have the ID of my Claude Managed Agents deployment handy. What can I search on in Terraform instead?**

A: Use `find_one_by` on the `anthropic_beta_deployment` data source in the Anthropic Terraform provider. It offers five filters, each optional:

- `agent_id` filters by agent ID.
- `created_at_gte` returns deployments created at or after a time, inclusive.
- `created_at_lte` returns deployments created at or before a time, inclusive.
- `include_archived` includes archived deployments when true, and defaults to false.
- `status` filters by `active` or `paused`, and cannot be combined with `include_archived`.

This example filters by agent:

```hcl
data "anthropic_beta_deployment" "example" {
  find_one_by = {
    agent_id = var.agent_id
  }
}
```